**`"type": "custom"` and `"type": "anthropic"` in `container.skills`**

`"custom"` and `"anthropic"` are values for the `type` field of an entry in `container.skills`, the list that attaches skills to a beta Messages request. As the Claude Cookbook's Python tutorial of October 15, 2025 shows, `"custom"` marks a skill you uploaded and is paired with the ID returned at upload. `"anthropic"` marks a pre-built skill and is paired with a short ID, such as `"pptx"` for PowerPoint. Either kind accepts `"version": "latest"`.

```python
{"type": "custom", "skill_id": skill.id, "version": "latest"}
{"type": "anthropic", "skill_id": "pptx", "version": "latest"}
```